**Ever since we went from 20 tools to around 90, Claude grabs the wrong one more often. Are we imagining this?**

Probably not. Claude's ability to pick the right tool degrades once more than 30–50 tools are available, and 90 is well past that range. Claude Platform's tool search tool addresses this directly. Rather than showing Claude the whole library at once, it loads a small, focused set of relevant tools on demand, so the choice is made among a few candidates. Selection accuracy stays high that way even when the catalog holds thousands of tools. To use it, run a Claude 4.5 or later model such as `claude-sonnet-5-6`, add a tool search tool to `tools`, and mark the other definitions with `defer_loading: true`.